`onSharingSourceNotification(unsigned int nShareSourceID)` is the share render listener callback that shows or hides the shared screen in the Windows Custom UI example of the Zoom plugin (anthropics/knowledge-work-plugins), built on the Zoom Meeting SDK. A value of `nShareSourceID` greater than 0 leads to three calls on the `ICustomizedShareRender` object: the source ID is set, the view mode becomes `CSM_FULLFILL`, and the render is shown. Any other value hides it.

```cpp
void onSharingSourceNotification(unsigned int nShareSourceID) {
    if (nShareSourceID > 0) {
        pShareRender->SetShareSourceID(nShareSourceID);
        pShareRender->SetViewMode(CSM_FULLFILL);
        pShareRender->Show();
    } else {
        pShareRender->Hide();
    }
}
```